**The `primary_owner_transferred` activity type**

`primary_owner_transferred` is a Claude Compliance API activity type, returned by `GET /v1/compliance/activities`, that records the transfer of the primary owner role to another member of the organization. It includes two string fields. `new_owner_id` is the tagged ID of the member who became the primary owner, and `previous_owner_id` is the tagged ID of the member who was the primary owner before the transfer.